**Q: Two things I want to trace: edits to our Claude CMEK setup, and the actual wrap/unwrap calls. Same log or different ones?**

Different ones. Changes to your customer-managed encryption keys (CMEK) configuration appear in Anthropic's Compliance API Activity Feed. Key operations, such as Anthropic asking your key management service to wrap or unwrap a data key, don't appear in that feed.

For key operations, go to your cloud's audit log, which can record every operation Anthropic performs with your key. Some providers need that logging turned on first, and the CMEK setup instructions list it as a prerequisite where that's the case. In AWS CloudTrail, some of the entries you'll find are expected errors.